# Decision guide: package and credential for calling Claude from TypeScript

A TypeScript project that may reach Claude through Microsoft Azure AI Foundry faces two choices in order. The first is the npm package, and the second is the way the client authenticates.

## Which package?

The answer follows from where the requests go.

- **Requests go through Microsoft Azure AI Foundry.** Choose `@anthropic-ai/foundry-sdk`, the Anthropic SDK for Microsoft Foundry. This library exists to give convenient access to the Claude API via Azure AI Foundry. Add it with `npm install @anthropic-ai/foundry-sdk`.
- **Requests go to the direct Claude API at api.anthropic.com.** Choose `@anthropic-ai/sdk`.

A developer who has a Foundry resource and wants to call Claude through it belongs in the first case. One who plans to call api.anthropic.com belongs in the second, and the Foundry choices below do not apply.

## Which credential, once Foundry is chosen?

The Foundry package's client class, `AnthropicFoundry`, supports two methods:

- **An API key**, supplied through the `apiKey` constructor option. This is the basic setup.
- **Azure AD (Microsoft Entra) authentication**, supplied through the `azureADTokenProvider` constructor option. This method is offered for enhanced security and takes the place of the API key.

A team that wants the enhanced-security option builds a token provider and passes it as `azureADTokenProvider`, leaving `apiKey` out of the constructor call. A team content with a key passes `apiKey`.